**Q: I manage Claude Code policy, and our allowlist is fairly broad. If a marketplace source matches both the allowlist and the blocklist, which one does Claude Code look at first?**

The blocklist. `blockedMarketplaces`, a managed setting that lists marketplace sources plugins may not come from, is checked before the `strictKnownMarketplaces` allowlist. A source here means the git repository, URL, or local path that Claude Code fetches a plugin marketplace from.

One limit deserves attention: the blocklist acts only on the sources it matches. It doesn't block a marketplace that's already registered from a source it doesn't match, so confirm which source a machine registered the marketplace from. When the blocklist does stop an installed plugin at session start, `/plugin` shows an error such as `Marketplace "<name>" is blocked by enterprise policy`.